Although `x-api-key` is listed as an optional header for `DELETE /v1/compliance/apps/chats/files/{claude_file_id}` in the Claude API's Compliance API, Anthropic's curl example for this irreversible Delete file call doesn't send it. The example passes two header options instead:

```bash
-H 'anthropic-version: 2026-10-21' \
-H "Authorization: Bearer $ANTHROPIC_COMPLIANCE_API_KEY"
```

The first gives the version value `2026-10-21`. The second passes the key as a bearer token, so the credential travels in the `Authorization` header.